An operations analyst at a logistics company wrote a report job that calls Zoom all afternoon, and it stops working about an hour after it starts. The zoom-oauth skill in the partner-built Zoom plugin states that access tokens from all four Zoom OAuth flows expire after 1 hour. How to renew depends on the flow. The Account flow (Server-to-Server or S2S, grant type `account_credentials`) and the Client flow for chatbots (`client_credentials`) renew by requesting a new token. The User flow (`authorization_code`) and the Device flow (`urn:ietf:params:oauth:grant-type:device_code`) use a `refresh_token`, which has a 90-day expiry. If the analyst's job uses S2S, it should request a new token when the hour is up; if it acts through a user's authorization, it should use the refresh token.